**Filling in missing rows without starting over**

Imagine a round with 40 cases and 3 repetitions whose `vN/results.jsonl` holds only 95 of the expected 120 rows, perhaps because the runner hit its `timeout`. In `/claude-api hillclimb`, which iterates on a Claude-powered app, the response is to issue the same runner command once more. The second launch carries on from where the first one ended. What makes the repeat safe is the runner's resume behavior, which is idempotent per (case, rep), meaning per repetition of each eval case.